An engineer writing a new skill in her copy of the Claude for Manufacturing plugin is about to paste color variables and table markup into the skill's instruction file so that its report matches the others.

The plugin's house style tells her to stop. All CSS and component detail stays in `shared/artifact-style.md`, and the style warns: "Do not let this rule grow SKILL.md files." SKILL.md is the file in question, and its delivery step is one line: "Render the report using the house artifact style,".

That line does two more things. It links to `shared/artifact-style.md` using a path relative to the skill's own folder, and it names the components the report uses. If her report has a freshness banner, a stat tile and a table, she names those three and leaves their styling in the shared file.